Priya runs platform engineering at a logistics company where developers reach Claude through a Claude apps gateway. Once a month she asks team leads to remind their people to go easy on usage, and she would prefer the gateway to stop overspending on its own.

The optional `admin` section of `gateway.yaml`, the gateway's YAML configuration file, turns this on. Adding it does two things. It enables `/v1/organizations/spend_limits`, an endpoint that mirrors Anthropic's public Admin API, and it enables per-developer spend enforcement on `/v1/messages`.

```yaml
admin:
  write_keys:
    - { id: terraform, key: "${GATEWAY_ADMIN_WRITE_KEY_TF}" }
```

A caller holding that write key can list, set and delete spend limits. The gateway reads its configuration file once, at startup, so Priya starts it again with `claude gateway --config /path/to/gateway.yaml` after the edit.